**I uncommented the `ca.pem` mount for self-hosted Claude Managed Agents on Docker Compose. I assume that's a one-time job that carries through upgrades?**

It has to be repeated. At each upgrade of self-hosted Claude Managed Agents on Docker Compose, copy `ca.pem`, the file holding your own certificate authority's certificate, and redo the `docker-compose.yml` edits. Do both before you start the new stack.

Uncommenting the line may also be only part of the edit. If the `cma-server` service has its own `volumes:` list, the mount to `/etc/cma-server/ca.pem` must be added to that list as well. Count that addition among the edits you repeat at upgrade time.